At a 3D-printing shop, a help-desk script should print Claude's reply only when the reply is really finished. The developer wants a dependable signal for that.

The Claude Messages API marks natural completion with `stop_reason: "end_turn"`, the most common value of the field that says why generation stopped. A Python handler tests for it and prints the text blocks:

```python
client = anthropic.Anthropic()
response = client.messages.create(
    model="claude-opus-5-6",
    max_tokens=1024,
    messages=[{"role": "user", "content": "Why is my print warping?"}],
)
if response.stop_reason == "end_turn":
    for block in response.content:
        if block.type == "text":
            print(block.text)
```

One case needs more care. If the shop later adds async tools and answers a slow slicing job with `status: "running"`, Claude can end its turn while that call is unfinished. The code above doesn't wait for it, so the script must send the call's result once it's ready.